A team running a customer-support agent switched on signed tokens for its ticketing tools one afternoon, and the agent's tool calls began to fail. The ticketing gateway's owner had planned to add token checking the following week.

The likely cause is the order of the rollout. With agent identity on a self-hosted Claude Managed Agents server, the server signs a short-lived JSON Web Token (JWT) that names the agent and sends it with the agent's MCP calls. The receiver, meaning the MCP server or gateway, has to be ready for it. If the agent starts sending tokens before the receiver accepts them, the agent's calls can fail.

The working sequence has two steps. First, the gateway's owner sets up the receiver to accept that agent's tokens. After that, the support team has the agent start sending them.